A platform engineer maintains a large set of skills for his team's repository. He wants Claude Code to keep showing Claude what more of them do, and he accepts spending some extra context on it.

The setting is `skillListingBudgetFraction`. It fixes how much of the context window goes to the skill listing, the per-turn list of skills and descriptions Claude sees. The value is a number above `0` and no higher than `1`. The default, `0.01`, reserves 1% of the window. Doubling it looks like this:

```json
{
  "skillListingBudgetFraction": 0.02
}
```

A higher value keeps more descriptions visible and uses more context each turn. The key works in any settings file, so he can commit it in the project's `.claude/settings.json`.